**I've been putting `${CLAUDE_PLUGIN_ROOT}` in front of templates and config files as well as scripts, and checking arguments at the top of each command. Is that what's recommended?**

Both habits match the best practices in the plugin-dev plugin's command-development reference for Claude Code. It says plugin commands should use `${CLAUDE_PLUGIN_ROOT}`, which resolves to the plugin directory's absolute path, for all plugin-internal paths: scripts, templates, configuration and resources. A template reference from its examples looks like this:

```markdown
Template: @${CLAUDE_PLUGIN_ROOT}/templates/review-report.md
```

On validation, the reference says to validate inputs early, and it spells that out as three checks: check required arguments, verify file existence and validate argument formats.